A fashion label's sourcing agent submits fabric quote requests to a mill's portal, and answers take minutes. The portal acknowledges each submission with several paragraphs of its own text, which the developer pastes into the tool's immediate reply.

For async tools on the Claude Messages API, that immediate reply is the first running result: a `tool_result` block with `status: "running"`. It should be short, say that the work is still running, and include what identifies the work, such as a job ID. Text from sources outside the application's control stays out of it, so the mill's paragraphs don't belong.

```json
{
  "type": "tool_result",
  "tool_use_id": "toolu_01",
  "status": "running",
  "content": "Quote request q-418 is still running."
}
```

The quote itself follows as a late result, another `tool_result` with the same `tool_use_id`. The request also needs the wait tool (`wait_20261101`, named `wait`) in `tools`.